Full access to the Apache Airflow REST API is available through an MCP server that ships as part of a Claude marketplace plugin. The plugin is Data Engineering (claude.com/marketplace/plugins/data-engineering), and the MCP server comes in addition to its more than 30 skills for DAG development, data analysis, dbt integration, lineage tracing and Airflow deployment.